An operator tidying a test cluster removed a finished conversation's container by hand. Later, a colleague reused that conversation's ID and got a 502 error.

This is documented behavior in the Kubernetes tier of the Claude Agent SDK hosting cookbook (anthropics/claude-cookbooks). The gateway routes each session using a session-to-pod-IP entry in Redis. Running `kubectl delete pod` works, but it leaves that entry stale until the next request on the session returns 502. Ending the session through the gateway cleans up the Redis mapping:

```bash
curl -X DELETE http://localhost:8080/sessions/demo \
  -H "Authorization: Bearer $ALICE_TOKEN"
```

Like every other session operation, the `DELETE` is owner-only, so the bearer token must belong to the tenant that created the session. In this example the session `demo` belongs to the demo tenant `alice`.